**Q: I'm new to this. What does an AI model actually do after pretraining, before any other training?**

It completes documents. Pretraining is the first training stage, in which the model learns by predicting "what comes next" across vast amounts of data. Claude Academy's course on AI capabilities and limitations calls the result a document completer. At this point the model has no concept of helping you. Treating your words as a request and answering them is assistant behavior, which a later stage called fine-tuning layers on top. A model that has been through pretraining alone continues text and has not yet been shaped into an assistant.